**Writing a Go service here. Can I ask the API where a session's memory store sits on disk, or do I have to build the path myself?**

You can read it from the API. In Claude Managed Agents (beta), the session's memory store resource carries the directory's full path in a field that the Go SDK calls `MountPath`. C# uses the same spelling, Java and PHP use `mountPath`, and the API's own name for the field is `mount_path`.

On a self-hosted sandbox, the path follows the pattern `/mnt/memory/<store>/`. Every attached memory store gets a directory of its own, so two attached stores mean two directories. An example value is `/mnt/memory/user-preferences/`. What you find there is a local copy of the store.